A freelance web developer named Aiko works with Claude Code inside VS Code. Her usage climbed sharply this week after she installed two plugins, a few skills and a new MCP server, and she has been switching them off one by one to guess which is responsible.

The Account & usage dialog in the VS Code extension can show her directly. Claude Code 2.1.174 (June 12, 2026) added usage attribution to that dialog, which opens with:

```
/usage
```

The attribution view shows cache misses, long context and subagents, and it breaks usage down per skill, per agent, per plugin and per MCP server. It covers either the last 24 hours or the last 7 days. Aiko looks at the 7-day window to compare her plugins, skills and server. The release note listed this addition for VS Code specifically.